**Sending an MCP request with no discovery step**

In Model Context Protocol (MCP) version `2026-07-28`, a client's first message to a server can be whatever request it actually needs. Should the server not support the version that request declares, an `UnsupportedProtocolVersionError` comes back listing the supported versions, and the client deals with it then. This direct approach is allowed because clients are not required to call `server/discover`, the RPC available to those who want to pick a version up front.